**Code review: a Python fallback router for Claude Fable 5.1 with preserved thinking**

This helper prepares Claude API requests for a conversation that normally runs on `claude-fable-5-1` and sometimes falls back to an older model. The conversation relies on preserved thinking, in which signed `thinking` blocks are replayed and the API's prefix check verifies that the content before each block is unchanged.

```python
def prepare(model, state):
    if model != state.last_model:
        state.system += "\nNote: a fallback occurred."
        for m in state.messages:
            if isinstance(m["content"], list):
                m["content"] = [b for b in m["content"] if b["type"] != "thinking"]
    return {"model": model, "system": state.system,
            "tools": TOOLS_BY_MODEL[model], "messages": state.messages}
```

**Comment 1, the banner.** Changing `model` is not an edit, but this note rewrites `system` and stays after the switch. That is the `system_rerendered` break.

**Comment 2, the filter.** Remove it. Stripping thinking on a switch is an edit made by the harness and can trigger `predecessor_missing`. The API already drops blocks that the current model cannot read, without rejecting the request.

**Comment 3, `TOOLS_BY_MODEL`.** Each list is constant, yet the lists differ between models. Where one model prefix-checks another's thinking blocks, that difference is a break, reported as `tool_set_changed` or `tool_schema_changed`. A fixed system prompt per model fails the same way. Both models need identical `system` and `tools`.

**Comment 4, testing.** A test that ends on the fallback turn will miss the banner and the stripped thinking. After a downgrade, the edit is reported only when Claude Fable 5.1 takes its next turn, so the test must switch back.

Suggested replacement:

```python
def prepare(model, state):
    return {"model": model, "system": state.system,
            "tools": state.tools, "messages": state.messages}
```

If the fallback model rejects `role: "system"` messages, leave them out of its request only.